**Decision guide: what to check before changing Claude Tag settings**

The Claude Tag API is a beta for Claude Enterprise organizations that controls whether and how Claude works in Slack. Match the planned change to its checks.

**Approving one more channel?** Set it up with `enabled` as `true`. Follow that directly by attaching every Bundle (a named set of access) that the channel requires, so tools are present in its first session.

**Turning Claude off by default?** Ask these questions first:

| Conversation | Effect of the off-by-default steps |
|---|---|
| Channels in use | Claude turns off, so enable approved channels first |
| Group direct messages | Claude turns off |
| Approved channel shared across a Slack Enterprise Grid | Claude might turn off |
| One-to-one direct messages | Not covered |

**Running a sync from version control?** Review the pending differences, since a sync can cut off running sessions or open up places where Claude was silent. A guest policy sets what Claude does while a Slack guest is present, and two of the three risks involve it:

| Pending change | Possible result |
|---|---|
| Guest policy changes | Running sessions end |
| A stored `false` is cleared | Claude turns on |
| A `restrict` guest policy is cleared | Claude answers while a Slack guest is in the channel |

Clearing means setting a value to `null` so that it is inherited again. A sync does this for settings that the configuration doesn't declare, so compare omissions in the repository against the second table.